An incoming chat message in a Zoom Video SDK app on Windows arrives through a callback, and the Zoom plugin's guide prints its text like this:

```cpp
void onChatNewMessageNotify(IZoomVideoSDKChatHelper* helper,
                            IZoomVideoSDKChatMessage* msg) override {
    std::wcout << L"Chat: " << msg->getContent() << std::endl;
}
```

Other events have their own callbacks. Joining and leaving a session trigger `onSessionJoin` and `onSessionLeave`. User events come through `onUserJoin`, `onUserLeave` and `onUserVideoStatusChanged`, screen share through `onUserShareStatusChanged`, audio through `onUserAudioStatusChanged`, and errors through `onError`. All of them are methods of `IZoomVideoSDKDelegate`.